**Advisor pairings for `claude-opus-4-7` and `claude-opus-4-8`**

`claude-opus-4-7` and `claude-opus-4-8` follow the same pairing rule as executors (the request's top-level `model`) in the Claude API advisor tool, which is in beta. The advisor is the model consulted for planning, written in the tool definition's `model` field. Both executors accept `claude-mythos-5-2`, `claude-fable-5-2`, `claude-mythos-5-1`, `claude-fable-5-1`, `claude-mythos-5`, `claude-fable-5`, `claude-opus-5-6`, `claude-sonnet-5-6`, `claude-opus-5-5`, `claude-opus-5`, `claude-opus-4-8`, `claude-opus-4-7` or `claude-sonnet-5-5`. A pairing outside that set returns `400 invalid_request_error`. For example, either executor can use this tool:

```json
{
  "type": "advisor_20260301",
  "name": "advisor",
  "model": "claude-sonnet-5-5"
}
```